An SMTP server whose certificate comes from your own certificate authority works with self-hosted Claude Managed Agents once the server trusts that authority. On Docker Compose with no certificate file configured yet, place the certificate next to `docker-compose.yml` under the name `ca.pem` and change its permissions:

```bash
chmod go+r ca.pem
```

In `docker-compose.yml`, uncomment the mount to `/etc/cma-server/ca.pem`. Then write `SSL_CERT_FILE=/etc/cma-server/ca.pem` in `.env` and restart. When `.env` names a file in `SSL_CERT_FILE` already, the certificate goes into that file instead, followed by a restart.